Some exclusions in the Search Console Page indexing report are expected, while others point to indexing problems. Telling the two apart, and interpreting the report's trends and exclusions template by template, is the purpose of a skill called `gsc-page-indexing-triage`. It is included in Google Search Console – Automations.app, a plugin listed in the Claude marketplace on claude.com.